Eddie AI, a video editing plugin in the Claude marketplace, makes three claims in its listing about preparing raw material. It syncs multicam footage, meaning footage shot on several cameras. It handles audio that was recorded separately. It also logs A-roll, the main footage, and B-roll, the supplementary shots. The listing puts this tersely: "Multicam? Synced. Separate audio? Handled. A-roll and B-roll? Logged."